**One event shape across poll, push and webhook delivery in MCP**

Whichever way an event reaches a Model Context Protocol (MCP) client, it arrives in the same structure. SEP-3415 (Events extension, Final, created 2026-10-05) uses it for the items in a poll result's `events[]` array, for the params of the push notification `notifications/events/event`, and for the body POSTed in a webhook event delivery. Two mode-specific details matter: webhook receivers also get non-event control bodies, and push notifications carry the subscription ID of their stream inside `_meta`. The shared structure is named `EventOccurrence`.